**So prompt-review in the Synthflow plugin is the one to run before a voice agent goes live, and call-review is for afterwards?**

That's correct. The prompt-review skill checks a voice-agent prompt before deployment. It looks for contradictions, missing context, tool/action alignment and escalation gaps. The plugin's other skill, call-review, works on calls that have already happened: it audits an agent's recent calls for unresolved outcomes, repetition, dropout and compliance risks. Both skills ship with the Synthflow plugin, which connects Claude Code to the Synthflow AI voice-agent platform through Synthflow's hosted MCP server.